**Spot what's missing?** *My Python call to the Claude Messages API sets `model`, `max_tokens`, `messages`, and `container={"skills": [{"type": "anthropic", "skill_id": "pdf"}]}`. That seemed like everything an Agent Skill needs.*

The `tools` array is missing. Naming a Skill in `container` tells the API which Skill you want, but Skills run in the code execution environment, so the request must also carry the code execution tool. Add this argument to `client.messages.create`:

```python
tools=[{"type": "code_execution_20250825", "name": "code_execution"}]
```

Your Skill entry is fine as written, because `type` and `skill_id` are the required fields and `version` is optional. The tool requirement applies whether the entry names one of Anthropic's pre-built Skills, like `pdf`, or a custom Skill that you uploaded.